A user who wants a standup update drafted from what they recently wrote in Slack can turn to a command built for that job. Its stated description is "Generate a standup update based on your recent Slack activity". That command is `standup`, which belongs to the partner-built Slack plugin and lives at `partner-built/slack/commands/standup.md` in the anthropics/knowledge-work-plugins repository on GitHub.